How can code tell that a Claude API response holds a finished summary? The `type` and `role` fields don't settle it, since they read `"message"` and `"assistant"` just as on a normal reply. The stop reason is the field to read. After a request for on-demand compaction, the beta feature that condenses a conversation and needs the `compact-2026-09-04` header, a completed summary arrives with `stop_reason` equal to `"compaction"`.